**How wide is a Claude Tag block rule by default, and should I narrow it to just the upload path?**

With only hosts specified, a block domain entry in a Claude Tag Bundle matches every port, method, and path, refusing requests to a host that Claude could otherwise reach. Narrowing it has costs: blocking only part of a host is less dependable and can break some tools. Even the full-width version has gaps, because a block entry doesn't stop every way of reaching a host. Opening a page with Claude's fetch tool is one route that it misses, so check which requests domain entries don't cover before depending on one. The Claude Tag API that creates these entries is a beta for Claude Enterprise organizations only.